# Migration steps: moving an existing coordinator to `multiagent_20261001`

These steps apply to Claude Managed Agents (beta). The SDK adds the `managed-agents-2026-04-01` header to `client.beta.agents.*` and `client.beta.sessions.*` calls automatically. A *coordinator* is the agent that delegates within a session, and its *roster* is the set of agents declared for it to delegate to.

**1. List what the switch enables.** On `multiagent_20261001`, `workflows` (dynamic workflows), `subagents` and `subagents.inline_agents` are all on by default. The last one allows the coordinator to define agents of its own and delegate to them.

**2. Decide on workflows before sending the update.** Switching to this type with no `workflows` field, or with `workflows: null`, turns dynamic workflows on, exactly as creating a new agent of this type does. State the setting explicitly instead of relying on that default.

**3. Decide whether self-defined agents are acceptable.** To limit the coordinator to its roster, disable only the inline part by setting `subagents.inline_agents` to:

```json
{"type": "disabled"}
```

Applying that value one level higher, as `subagents: {"type": "disabled"}`, goes further and turns the roster off as well, which is the wrong move if the existing workers should stay available.

**4. Repeat the restriction under `workflows` if workflows stay on.** Disable `inline_agents` there too, and name the permitted workers in `workflows.predefined_agents`.

**5. Update first, then start a session.** The set of agents a coordinator can delegate to is changed on the coordinator agent, through its `multiagent` field. Send that agent update, and afterwards create a session that references the coordinator.